A developer building a weather-alert service runs an agent that must call her forecast provider. She pasted the full address, `https://api.example.com:443/v2/forecast`, into the list of places the agent may contact.

In Claude Managed Agents (beta), a cloud environment defines the sandbox where the agent runs. With `limited` networking, its `allowed_hosts` field lists the hosts that sandbox can reach. Entries are bare hostnames or wildcard patterns such as `*.example.com`, and they must not include a URL scheme, port, or path. She strips the entry down to the hostname with the Python SDK:

```python
environment = client.beta.environments.create(
    name="api-access",
    config={
        "type": "cloud",
        "networking": {
            "type": "limited",
            "allowed_hosts": ["api.example.com"],
        },
    },
)
```

The `https://`, the `:443` and the `/v2/forecast` all stay out of the list.